**Q: First time creating an agent with Claude Managed Agents. Who does it run as if I configure nothing, and do I have to supply an ID for that?**

It runs as the Anthropic-managed service account, and no ID is needed. In the Create Agent endpoint (POST `/v1/agents`, in beta, requiring `managed-agents-2026-04-01` in the `anthropic-beta` header), `execution_identity` names the execution principal for the agent's runs, and the service account is the default. Its object holds only a type and carries no identifier:

```json
"execution_identity": {"type": "service_account"}
```

Sending that object, sending null, and leaving `execution_identity` out all store the same default. The other option is type `aws_role`, which does take an identifier, the IAM role's ARN in `role_arn`.